**How `fallbacks` fails in a Claude API batch**

`fallbacks` is not accepted on requests inside a Claude API batch. The point of failure depends on whether a `server-side-fallback` beta is in use:

| `server-side-fallback` beta | Outcome |
| --- | --- |
| In use | Creating the batch fails with a 400 error that names the request |
| Not in use | That request comes back as an errored result |

Neither case gives the request fallback to another model, so leave `fallbacks` off batch requests.